Over 6,000 connectors and plugins are in the Claude Marketplace, and they are how Anthropic's proactive agent app links to the tools that a business runs on. Shopify, Canva, HubSpot, Docusign, LinkedIn, Gusto, Stripe, Intuit QuickBooks, Slack and Gmail all appear among Anthropic's examples of such tools. The app that can use them is Claude Duet, which was built for professionals and small business owners.